**Q: I've managed automation tools for years, and the hard part is always knowing what everyone has running. A colleague told me the Tray.ai plugin for Claude comes with audit trails. Is that correct?**

Your colleague is right, going by Tray.ai's listing in the Claude marketplace. The listing names three oversight features: centralized management, audit trails and governance controls. It says that these "give your team visibility and oversight across all automations", which speaks to the problem you describe. Governance also appears in the plugin's tagline, "Automate 700+ apps & workflows with governance". Tray.ai itself is the plugin that connects Claude to your applications so that you can build and automate workflows.